**How to unit-test spend-cap handling for the Claude Messages API in Python**

A monthly spend cap is hard to reach on purpose, so test the handling with a fixture that mirrors the HTTP 429 body the Claude API sends when an organization has crossed its tier's cap.

```python
SPEND_CAP_BODY = {
    "type": "error",
    "error": {
        "type": "rate_limit_error",
        "message": (
            "You have reached your API usage limits: your organization has "
            "crossed its monthly API usage threshold, set based on your "
            "organization's API tier. You will regain access on "
            "2026-09-01 at 00:00 UTC."
        ),
        "details": {"error_code": "enforced_spend_limit_reached"},
    },
    "request_id": "req_018EeWyXxfu5pfWkrYcMdjWG",
}

def retry_is_useful(status, body):
    details = body.get("error", {}).get("details") or {}
    capped = details.get("error_code") == "enforced_spend_limit_reached"
    return status == 429 and not capped

def test_spend_cap_is_not_retried():
    assert not retry_is_useful(429, SPEND_CAP_BODY)
```

1. **Keep the fixture faithful.** The message names the monthly threshold set by the API tier and the time access returns. The error type must stay `rate_limit_error`, because a real rate limit uses that type as well and the test should prove that the code looks deeper.
2. **Leave out `retry-after`.** If the test also mocks headers, omit this one, since the spend-cap response does not carry it.
3. **Assert that no retry is scheduled.** Further attempts fail until access resumes, whether the application sends them or the SDK's automatic retries do.
4. **Assert that a person is notified.** Usage remains paused until 00:00 UTC on the first of the next month unless someone requests a higher limit, and a higher tier brings access back.